`agent_toolset_20260401` is the toolset given to an example contract-review agent that uses dynamic workflows (background runs of many agents) in Claude Managed Agents (beta). Its `default_config` sets the permission policy to `auto`, and its `configs` list disables two tools by name, `web_fetch` and `web_search`. The Python argument to `client.beta.agents.create` reads:

```python
tools=[{"type": "agent_toolset_20260401",
        "default_config": {"permission_policy": {"type": "auto"}},
        "configs": [{"name": "web_fetch", "enabled": False},
                    {"name": "web_search", "enabled": False}]}]
```

Dynamic workflows need the `multiagent_20261001` type, which Amazon Bedrock does not accept.